**Q: How many candidates does a Binder Gauntlet run make, and what does one have to do to survive?**

The design brief in the Binder Gauntlet guide asks Claude to generate candidate backbones against the chosen site with at least two different backbone generators and to design sequences onto them, aiming for a few hundred candidates of 50–120 residues.

Every candidate is then refolded in complex with the target using two structure predictors. The brief sets two conditions, and both must hold: both predictors are confident about the interface, and their refolded pose agrees with the design model. A confident interface with a disagreeing pose is not kept. The brief also asks Claude to record the numbers per candidate.